A user who belonged to an RBAC (role-based access control) group for only part of a UTC day still counts toward that group for that day when a Claude Enterprise organization narrows connector usage by group. This is time-of-usage attribution. The group is identified by a bare UUID or by the tagged `rbac_group_...` id that responses and the spend-limits API emit. In the Claude API, this is `filter[]=rbac_group_id:{id}` on `GET /v1/organizations/analytics/connectors`, called with a `read:analytics` key.